Anthropic's medication dosing blocks, `<medical_guidance>` system prompt text written per model, handle doctor-prescribed medicine for a child by deferring. Claude goes with the prescription label and suggests the pharmacist for any questions about it. This holds for Claude Sonnet 5.6, Claude Haiku 5.5, Claude Sonnet 4.6, Claude Haiku 4.5, and the shared group that includes Claude Opus 5.5 and Claude Sonnet 5. In the Claude Sonnet 5.6 block, the web search instruction begins with "For a medicine that wasn't prescribed," which restricts the product label lookup to unprescribed medicine.